Professor Daniel MacArthur of the Centre for Population Genomics said his team was working with Anthropic, the Murdoch Children's Research Institute and the Victorian Clinical Genetics Service on a multi-agent approach to rare disease diagnosis. The approach uses teams of AI agents, each specialised to search for one type of information: one might check population databases, another clinical registries, another the published literature. He said they were building towards agent teams that work together 24 hours a day and update human curators whenever something could be relevant to a particular child's case.